# How to show the chosen tool in a status line (Python, Claude Messages API)

A status line is the one line of text that your UI shows while the user waits. These steps make it name what Claude is doing during a tool call. They were written in September 2026 for Claude Sonnet 5 (`claude-sonnet-5`), and newer models may give different results.

1. **Switch the request to streaming.** Where your tool loop sends its request, replace `client.messages.create(...)` with `client.messages.stream(...)`.

2. **Map tool names to words for the user.** A small dict is enough:

   ```python
   STATUS = {
       "lookup_project_status": "Looking up project...",
   }
   ```

3. **Write a display function.** `on_status` is your own function. It takes a string and shows it as the status line.

4. **Watch for `content_block_start`.** This is the first event of a tool call's content block. For a tool call it looks like this:

   ```json
   {"type": "content_block_start", "index": 0,
    "content_block": {"type": "tool_use", "id": "toolu_01",
                      "name": "lookup_project_status", "input": {}}}
   ```

   The `content_block` has the type `tool_use`, an `id` for the call and the tool's `name`. Its `input` is empty at this point.

5. **Update the line right away.** When that event arrives, look up the `name` in `STATUS` and pass the result to `on_status`. The event above puts "Looking up project..." on the screen.

6. **Collect the finished response.** Once the stream has ended, call `stream.get_final_message()`. You get the same kind of object that `client.messages.create(...)` gave you, so the code that follows in your tool loop needs no edits.